At a twelve-person architecture studio on a Claude Team plan, nobody has touched the plugin settings. An architect selects **Publish to org** on the plugin he made, expecting to wait for the founder's approval, and no approval step appears.

On a Team plan, the organization's **Publishing** setting is **Open** unless an Owner has changed it. Under **Open**, a member's Claude plugin is published to the organization's library without review.

Publishing without review isn't always immediate. Where the organization scans what members publish, the plugin goes live only after the security scan passes. If the founder, as an Owner, wants to approve plugins first, the option for that is **Requires review**. Once the plugin is in the library, an Owner decides who can find and install it.